# Timeline of a two-person Zoom Video SDK session

This sequence follows one session from start to finish, using the rules in the Zoom plugin's `build-zoom-video-sdk-app` skill (anthropics/knowledge-work-plugins). The skill calls the SDK event-driven, so the app renders video in response to events it has registered for with `client.on`. Here `client` is the SDK client and `stream` is its media stream.

**Before anyone joins.** No session exists. The Video SDK creates sessions just-in-time, and there is no numeric meeting ID as there is in Zoom Meetings.

**The first participant joins.** This join creates the session. The first argument is the topic, a string of the developer's choosing that acts as the session ID.

```javascript
await client.join('my-custom-session-123', signature, 'User Name');
```

**The second participant joins.** Passing an identical topic places this person in the same session. The first participant's app receives `user-added`, a required event, and checks `bVideoOn`.

```javascript
await client.join('my-custom-session-123', signature, 'Another User');
```

**The second participant's camera turns on.** The event `peer-video-state-change` arrives with a payload holding `action` and `userId`. Because `action === 'Start'`, the handler calls `stream.attachVideo(userId, VideoQuality.Video_360P)` and appends the returned element to the page.

**The camera turns off.** The same event fires again. This time `action` is not `'Start'`, so the handler calls `stream.detachVideo(userId)`.

**The second participant leaves.** The required `user-removed` event fires, and the app cleans up that person's video.

```javascript
client.on('user-removed', (payload) => { stream.detachVideo(payload.userId); });
```